On Monday morning an independent recruiting consultant tries to remember where things stand with the companies he has emailed. Some showed interest, a few are booked, one became a client, and he suspects something is waiting on him.

If he runs his outreach through Meerko, the plugin on the Claude marketplace that finds B2B leads and sends email sequences from a user's own Gmail or Outlook, the component to use is pipeline. According to Meerko's listing, pipeline lets the user see who is interested, who is booked and who is won, and it also shows what needs the user's attention. That covers both of his questions: the status of his contacts and the items waiting on him. The pipeline component uses the Meerko MCP server, the same server that the plugin's find-leads, first-customers, triage-replies and write-sequence components use.